Podcast hosts prepare for interviews by loading a guest's book into a research tool. The developer wants to hand the PDF over once from Python and get back a short handle for later questions to Claude.

The Files API provides that handle. In the Python SDK, `client.files.upload` takes a `file` tuple of three items: the filename, a file object opened in binary mode, and the MIME type.

```python
import anthropic

client = anthropic.Anthropic()
with open("/path/to/document.pdf", "rb") as f:
    file_upload = client.files.upload(file=("document.pdf", f, "application/pdf"))

source = {"type": "file", "file_id": file_upload.id}
```

The `id` on the returned object is the `file_id`, and `source` becomes the `source` of a `document` block in a Messages API request. On Microsoft Foundry this needs a Hosted on Anthropic deployment. Amazon Bedrock and Claude Models on Google Cloud (Google managed) accept only base64 sources.